An engineer at a solar equipment maker often explains designs aloud in partner meetings. The confidentiality agreement on his desk says spoken information must be labeled in writing afterward, and he asks the legal team how much time is normal.

The triage-nda skill, in the Legal plugin of Anthropic's knowledge-work-plugins repository, addresses this under marking requirements, which are terms requiring information to be marked as confidential. The check sits within the skill's review of how a non-disclosure agreement defines confidential information. It is conditional: if marking is required, the question is whether the requirement is workable.

The skill treats written marking within 30 days of oral disclosure as standard. The legal team can compare the agreement's deadline with that 30-day figure. A clause giving the engineer 30 days to follow a conversation with written marking matches the skill's standard.